Building a more robust application on Claude involves refining its prompts, and that means finding the edge cases where a prompt may fall short, rating results one by one, and checking that results stay consistent across test cases. These are the tasks that the Evaluation tool supports. The description dates from the July 2, 2024 Claude Cookbook guide on retrieval augmented generation, where a graded question asked how the tool helps improve prompts.